**`claude mcp add --transport http` for remote MCP servers**

`claude mcp add --transport http` registers a remote Model Context Protocol (MCP) server with Claude Code. It is the command to use when a server's setup instructions supply an `https://` URL:

```bash
claude mcp add --transport http example https://mcp.example.com/mcp
```

An API key or token header from the instructions goes in `--header`. Endpoints described as SSE (Server-Sent Events, a deprecated transport) follow the SSE setup. Claude Code v2.1.265 or later tries HTTP first and switches to SSE when the server doesn't accept HTTP. On earlier versions, or to connect over SSE directly, pass `--transport sse`.